Results from certain Claude API tools appear already worked into Claude's answer, with no extra round of user interaction to supply them. The reason is that Claude executes those tools internally and folds their output straight into its response. Your application doesn't run them and doesn't produce their results, which sets them apart from client tools answered with `tool_result` blocks. Tools handled this way, such as web search, are called server tools.